**Once the reference data is loaded into DuckDB, the healthcare fraud-detection skill still leaves the original CSVs and text files lying around. That's deliberate, right?**

Yes, it is by design. The fraud-detection skill in Anthropic's anthropics/healthcare repository keeps the raw reference source files, such as CSVs and unzipped TXTs, on disk alongside `reference.duckdb`, the database that holds its reference tables. The skill never deletes them.

Their role is to be the audit trail, and nothing in the skill depends on them. Detectors and anything that gets cited read from DuckDB instead. The raw files also remain available to the skill's Discovery and Synthesize agents, which may grep them when exploring the data.